If you want to inspect the program behind a workflow run in the Claude Managed Agents beta, the agent that wrote it can print it for you. Two conditions come first: the run is over, and the session's status is `idle`. Your request should ask for a verbatim copy and rule out a new run, for example "Print the workflow that you started the run with, word for word, in one code block. Do not start another run." Deliver that text to the session as a `user.message`.